**Step-to-file mapping of the clinical-trial-protocol skill**

The Full Workflow Logic of the clinical-trial-protocol skill (Anthropic's anthropics/healthcare repository) runs six steps in order, numbered 0 to 5. Each step maps to a subskill, a markdown file of instructions:

```
Step 0: references/00-initialize-intervention.md
Step 1: references/01-research-protocols.md
Step 2: references/02-protocol-foundation.md
Step 3: references/03-protocol-intervention.md
Step 4: references/04-protocol-operations.md
Step 5: references/05-concatenate-protocol.md
```

Step 2 covers protocol sections 1-6, Step 3 covers sections 7-8, Step 4 covers sections 9-12, and Step 5 performs the final concatenation.